SEP-414 is a Model Context Protocol (MCP) proposal titled "Document OpenTelemetry Trace Context Propagation Conventions". Created on 2025-04-25, it belongs to the Standards Track type and has reached Final status. Its text is kept as a historical record of the design as it was accepted, which means that protocol changes made after finalization do not appear in it. Anyone who needs the authoritative requirements for MCP should read the current MCP specification and its changelog rather than rely on SEP-414 alone.